The Claude Code champion kit is a Claude Help Center guide written for an engineer who wants more of their team to use Claude Code. It explains the three behaviors of a champion (sharing discoveries, being the person people ask, and growing the circle of active users) and adds a thirty-day playbook, guidance for responding to common concerns, and a quick-reference sheet that can be handed to any colleague. Its contents are patterns to pick from. An engineer uses the parts that suit the team and sets the others aside, because the kit is not a checklist to finish.